**`oidc.allowed_groups` and token refreshes without groups**

`oidc.allowed_groups` decides what happens in the Claude apps gateway when a token refresh arrives without groups. The gateway rereads a developer's groups at every refresh, so an identity provider that omits them leaves the developer with none. With `oidc.allowed_groups` set, the session ends. Without it, requests shift to an upstream that has no `groups` list, or, if every upstream has one, fail with the `400` error "you aren't in a group that can use this gateway". Upstream `groups` lists require Claude Code v2.1.314 or later on every replica.